A 401 `authentication_error` whose message begins `CORS requests are not allowed for this Organization` is the Claude API's response to a blocked browser request. CORS refers to cross-origin requests, which is what a request sent directly from a browser is. The cause is an organization or workspace setting, such as Legacy zero data retention or HIPAA readiness. The API returns this error even though the credential is valid.